**Q: I heard Claude Design can be used right from a chat now. Is that true, and what does it look like?**

That's correct. As of Anthropic's September 16, 2026 update, Claude Design works inside your Claude conversations. In the example Anthropic showed, someone in a chat asks for a holiday window sign, and the Claude Design file opens on a canvas beside the chat, so the conversation and the design sit next to each other. From there you can edit the design with Claude or change it directly. The Design template is in beta on paid plans, and on Enterprise it stays off until an Owner turns it on.